**I inherited a repo whose config says `claude-opus-4-8`. Is that the newest Opus, or should I be using something else?**

It isn't the newest. `claude-opus-4-8` is Claude Opus 4.8, which came out on May 28, 2026 and now carries the lifecycle status "Active (legacy)". The "Active" half means the model is still available, so the repo's requests can keep using it. The "legacy" half means a successor exists: Claude Opus 5.6 is the current Opus model, and Anthropic suggests that you consider migrating to it. Anthropic's migration guide for Claude Opus 5.6 covers what changes when you move from Claude Opus 4.8, so read that before you swap the model.